Claude's Support team handles Ping Identity SSO/SCIM cases that admins of Enterprise plans or Console organizations can't settle alone. Contact them when SCIM and SSO attributes appear identical but people still can't reach their seats, when you need to know the email Claude recorded during SCIM provisioning for specific people, when ghost accounts (wrong-email seats) or rogue free orgs need cleanup, or when an out-of-seats error appears despite available contracted seats. Include the organization's domain, the affected person's email and screenshots of the attribute mappings.